**Q: Our trial doesn't target any vulnerable group, but I have a feeling the protective regulations could still kick in if someone's circumstances change partway through. Does the protocol template in Anthropic's Clinical Trial Protocol skill back that up?**

Yes, it does. Section 5.5 of the NIH/FDA clinical trial protocol template, "Strategies for Recruitment and Retention," notes that the regulations on vulnerable populations apply if any participants are members of a designated population, even when that group is not the study's target population. Its example is a participant who becomes a prisoner during the study. Prisoners are among the vulnerable participants the template lists, so those regulations would then apply to the trial.